An IT administrator hands a new laptop to an engineer, who soon reports that she can't reach its coding session from her phone. Claude Code tells her:

```text
Your organization requires Trusted Devices for Remote Control, but this device is not enrolled
```

She asks the administrator how to register the laptop. Remote Control is the Claude Code feature that connects claude.ai/code or the Claude mobile app to a session running on a user's machine. This message appears when the organization has Trusted Devices enabled and the machine in question has not enrolled yet.

The administrator's answer is short: run `/login` in Claude Code on the new laptop. Enrollment takes place as part of sign-in, so signing in is what enrolls the machine.